A note too long to hold reliably must not be half-read without anyone being told. The required handling is to record the problem in the output `flags` and then go through the note one section at a time. In the ordinary case the whole note is read once, and headers like HPI, PMH, Medications or Assessment/Plan serve as `location` hints. These reading instructions for Claude come from Step 2 of the clinical-note-extract skill in the anthropics/healthcare GitHub repository.